For work on Datadog logs and events from Claude, four tools are listed. Logs are paired with a search tool and an analysis tool, and events with a search tool and an aggregation tool:

```
search_datadog_logs
analyze_datadog_logs
search_datadog_events
aggregate_events
```

All four come with the Datadog connector on Claude's marketplace, which lets users investigate their Datadog telemetry in natural language.